Dmitri's script correctly spots `rm -rf` in a command Claude Code is about to run. It doesn't yet return anything to Claude Code, and he needs the exact reply that makes it stop the call.

His script is a `PreToolUse` hook, which Claude Code runs before a tool call. To block the call, it writes this JSON decision to stdout:

```json
{
  "hookSpecificOutput": {
    "hookEventName": "PreToolUse",
    "permissionDecision": "deny",
    "permissionDecisionReason": "Destructive command blocked by hook"
  }
}
```

`permissionDecision` set to `"deny"` is the refusal, and `permissionDecisionReason` explains it. Claude Code reads the decision, stops the tool call from executing, and passes the reason on to Claude. For commands Dmitri doesn't object to, exiting 0 with no output leaves the call to the normal permission flow.